**How many MCP servers one agent can declare**

Twenty is the maximum number of Model Context Protocol (MCP) servers that a single agent can declare. Each of those servers needs a `name` that differs from every other server name in the list. Both constraints apply to the `mcp_servers` array, which is specified at agent creation when using the MCP connector in the Claude Managed Agents beta.